**Q: I committed our OpenTelemetry exporter variables to the repo's `.claude/settings.json` so the whole team would report metrics, but nothing is being exported. What did I miss?**

The location is the problem. Claude Code ignores the OpenTelemetry exporter variables when they appear in a repository's settings files. The only exception is some values that turn telemetry off, so a repository file can't be used to set up exporting for the team.

Move the variables to one of two places. For a whole organization, set them in managed settings, such as the organization's `managed-settings.json`. Otherwise, have each person set them in their own `~/.claude/settings.json`. The committed file remains the right place for shared permissions, hooks, and the plugin marketplace.